Marguerite, a retired chemistry teacher who tutors teenagers, had a harmless homework question blocked while using Claude. What bothered her more was that she found the explanation confusing. She complained to her sister and assumed that was the end of it.

Anthropic wants both complaints. It encourages users to reach out by email with feedback on its safety measures, such as the detection models that flag potentially harmful content and the safety filters that may block responses. It also asks for feedback on how those measures are explained to users, so the confusing explanation is a fair subject for her email.

Anthropic acknowledges that the features are not failsafe and can produce false positives, where harmless content is flagged, or false negatives, where harmful content is missed. It says user feedback plays a key role in improving these safety systems.